Zscaler MCP Server is a plugin listed in the Claude marketplace on claude.com. Its listing sits among the marketplace's plugin pages, at the address https://claude.com/marketplace/plugins/zscaler-mcp-server. The page marks the plugin with the label "Anthropic verified", and it includes a "Plugin source" entry with a "View source" link.